The Zoom plugin's OAuth 5-Minute Preflight Runbook lists two separate Zoom OAuth endpoints under a step it calls the endpoint split. The authorize URL is `https://zoom.us/oauth/authorize`, and the token URL is `https://zoom.us/oauth/token`. According to this runbook from the partner-built Zoom plugin for Claude, a token request that returns a 404 or HTML is a cue to verify which endpoint the request is calling.